**How to check a host before setting up OpenShell for Claude Managed Agents**

The OpenShell quickstart in anthropics/claude-quickstarts runs the tool calls of Claude Managed Agents sessions inside NVIDIA OpenShell sandboxes on your own machine. Its first step verifies that the machine qualifies. Run these five commands:

```sh
docker version --format '{{.Server.Version}}'   # 28 or later
jq --version                                    # 1.6 or later
ant --version                                   # 2.0 or later
ant auth status                                 # shows a login
uname -r                                        # Linux: 6.2 or later
```

1. **Compare the versions.** Docker must be 28 or later, `jq` 1.6 or later, and the `ant` CLI 2.0 or later. The kernel minimum of 6.2 applies to Linux.
2. **Confirm a login.** If `ant auth status` shows none, run `ant auth login` or export `ANTHROPIC_API_KEY`. Putting the API key in `.env` does not help, because the `ant` CLI does not read that file.
3. **On Linux, account for Landlock.** The quickstart needs the Landlock kernel feature, and none of the commands above tests for it. A missing feature shows up later, at the first session: `policy.yaml`, the file that defines what the sandbox may do, sets `hard_requirement`, so the sandbox refuses to start on a kernel that cannot enforce Landlock. Move to a kernel with Landlock on. Do not switch to `best_effort`, which starts the sandbox with no filesystem rules at all.
4. **On macOS, check the hardware and Docker settings.** The Mac needs Apple silicon and Docker Desktop, with host networking turned on and Enhanced Container Isolation turned off.

For anything else in doubt, consult OpenShell's support matrix at https://docs.nvidia.com/openshell/latest/about/support-matrix.